The default cap on Claude Platform workspaces is 1,000 for each organization. Two kinds are excluded from the count: archived workspaces and the default workspace that every organization has. An attempt to create another workspace at the cap fails with a `400` error carrying the message `Workspace limit reached`. Organizations that need a higher number must contact their account team.